**Design note: AWS-side choices for rolling out Claude Code on Amazon Bedrock**

**Account layout.** Claude Code gets its own dedicated AWS account. This follows the recommended setup, because a separate account makes costs simpler to track and access simpler to control.

**Marketplace permissions.** Alongside the Bedrock model actions, the IAM policy carries a statement with the Sid `AllowMarketplaceSubscription`. It allows `aws-marketplace:ViewSubscriptions` and `aws-marketplace:Subscribe` on Resource `"*"`. The wildcard is paired with this condition, which must stay in the policy as written:

```json
"Condition": {
  "StringEquals": {
    "aws:CalledViaLast": "bedrock.amazonaws.com"
  }
}
```

**Token-based access.** Developers who authenticate with `AWS_BEARER_TOKEN_BEDROCK` usually hold a narrower policy than a full IAM role provides. We include `bedrock:GetInferenceProfile` for them. Omitting it would not break requests, since Claude Code retries once with the alternate request shape, but every new model would cost one more round-trip. The grant avoids that retry.

**Content filtering.** Amazon Bedrock Guardrails handle filtering. A Guardrail is created in the Amazon Bedrock console, and a version of it is published. Wherever cross-region inference profiles are in use, Cross-Region inference must be enabled on the Guardrail as well.

**Cost and latency.** Bedrock service tiers are the lever for this trade-off. Claude Code reads `ANTHROPIC_BEDROCK_SERVICE_TIER`, which accepts `default`, `flex`, or `priority` for Invoke API requests. Bash and Zsh users run `export ANTHROPIC_BEDROCK_SERVICE_TIER=priority`, and PowerShell users run `$env:ANTHROPIC_BEDROCK_SERVICE_TIER = "priority"`. We check each model and region before choosing, because tier availability differs among them.